**Hosting a Claude commerce agent that calls your MCP server**

A business that wants a hosted shopping or merchant agent, one that reaches the business through its MCP server, points a deploy script at the agent's directory:

```bash
scripts/deploy_managed_agent.sh shopping-agent/managed-agents/shopping-agent
```

An equivalent path under `merchant-agent/` selects the merchant agent, and the `--live` flag is what performs the actual deployment. The skills and contracts are the ones shared with the other two runtimes. Anthropic's commerce-agents repository calls this route the Managed Agents path.